**Q: Where is Claude Code supposed to get the API details when it builds a part of "Ship Your First Managed Agent"? And what does it touch?**

From the comments on the stub functions in `agent.py`, the placeholders that `raise NotImplementedError` and are grouped into four parts. The workshop's CLAUDE.md tells Claude Code to begin each part by reading that part's stub comments. They give the exact call shapes for Claude Managed Agents and the values that cannot be looked up: model constants, mount paths and the beta header. Claude Code is to use them as written.

The scope is narrow. Claude Code implements only that part's functions, plus the small additions that the comments name in earlier functions. The file lists these as the roster in `setup_agent()`, the memory resources in `start_session()` and the second skill.